**An untrusted repository can run hooks in a non-interactive Claude Code session**

A repository that you have never marked as trusted can still get its hooks executed and its MCP servers connected, with no workspace trust dialog and no per-server approval prompt shown. That is the behavior of a non-interactive Claude Code run, `claude -p`, when it picks up the project's `.claude/settings.json` and `.mcp.json`. It applies whenever the command leaves out `--bare`, the flag that skips auto-discovery of hooks and MCP servers.